Volunteer turnover is high at a food-bank network, and its developer is wiring up a service that uses the Claude API to match donated stock with pantry requests. Whoever builds it today may be gone by spring, so the question is which key the service should run on.

A personal API key is a poor fit, because it stops working when its user is removed from the organization, and the matching service would fail at that moment. A service account key suits the job. It acts as a service account (`svac_...`), a non-human identity, and it continues to work after the user who created it is removed. It does stop working if the service account is archived, so that account must stay unarchived for as long as the service runs. The developer creates the key in the Claude Console.